The `agent.thinking` event in Claude Managed Agents carries no text. It is a start-of-work signal, not the reasoning content, and there is no `thinking.text` field to display. The assistant-ui × Claude Managed Agents quickstart reflects this in its reducer, the function that maps session events to chat messages, which renders an empty reasoning part for the event on purpose. The quickstart's setup guide warns against wiring a component to show `thinking.text`.